**`a request sent without streaming` in a Claude Code error**

This phrase means that a streaming request failed and Claude Code re-sent it without streaming. A re-sent request of this kind limits the reply to 64,000 output tokens, and a reply cut off at that size produces:

```text
API Error: Claude's response exceeded the 64000 output token maximum for a request sent without streaming. The CLAUDE_CODE_MAX_OUTPUT_TOKENS environment variable cannot raise this limit.
```

Before v2.1.299, no such message appeared: the turn ended as if the truncated reply were complete.